# Troubleshooting: "We enabled HIPAA in Claude Enterprise, so why isn't everything covered?"

**Symptom.** The Primary Owner activated HIPAA compliance and accepted Anthropic's Business Associate Agreement (BAA). Members keep using Claude Code and Cowork, and someone points out that this use may be outside the BAA.

**Cause 1: a step is missing.** Enabling HIPAA does not apply the HIPAA configuration, which the Primary Owner must apply separately to Claude Code (local mode) and Cowork (local mode). Nothing has to look broken in the meantime, because both products remain usable wherever an Owner has them turned on. Until the configuration is applied, coverage stands as follows:

| Product | Coverage |
| --- | --- |
| Claude Code in the terminal or Claude Desktop's Code tab, with zero data retention (ZDR) for Claude Code | Covered through ZDR, for qualified accounts only |
| Claude Code without ZDR for Claude Code | Not covered |
| Cowork | Not covered |

**Fix.** Ask the Primary Owner to apply the HIPAA configuration to both products.

**Cause 2: the feature is an excluded beta.** Claude Design, Claude Slides and Claude Docs are in beta and are not covered under the BAA. Applying the HIPAA configuration does not make them eligible.

**Cause 3: the work happens in another organization.** The BAA covers only the single organization that accepted it.